The `<skill-name>` directory in `.claude/skills/<skill-name>/SKILL.md` is required for Claude Managed Agents (beta) to discover a skill in a mounted GitHub repository at session start. Each skill gets its own folder directly under the `.claude/skills` directory at the repository root, and its `SKILL.md` file goes inside that folder. A file placed at `.claude/skills/SKILL.md` has no skill directory around it and isn't discovered.

```
.claude/skills/release-process/SKILL.md   discovered
.claude/skills/SKILL.md                   not discovered
```